`os.path.basename()` in Python and `path.basename()` in TypeScript are the functions for sanitizing the names of files downloaded from the Claude API's code execution tool, the server-side tool that runs code in a sandboxed container. Always apply one of them before writing a downloaded file to disk, which prevents path traversal attacks. The files should also be written to a dedicated output directory.

```python
import os

safe_name = os.path.basename(filename)
```